A coder at an orthopedic clinic has a chart with two relevant parts. The plan mentions a joint injection and a possible scope, and a separate write-up describes only the injection. She needs to decide which part to code from.

According to the procedure-coding skill in Anthropic's anthropics/healthcare repository, the write-up of the procedure is the place to look. The skill counts as a procedure or surgery anything with an incision, injection, scope, repair or manipulation, and its instruction to Claude reads: "Abstract from the procedure note, not the plan." To abstract here means to pull out each billable service. This fits the skill's broader aim of listing only services performed at the encounter and leaving off those planned but not performed.

In her chart, the injection goes on the list because the procedure note documents it. The scope, which appears only in the plan, does not.